**Only 20 service accounts come back when I list workspace members. Max page size?**

The maximum is 100. Twenty is the default page size of the Claude API's List Service Account Workspace Members endpoint, and you change it with the optional `limit` query parameter, which sets the number of results per page and accepts values from 1 to 100:

```
GET /v1/organizations/workspaces/{workspace_id}/service_accounts?limit=100
```

If the workspace has more service account members than fit on one page, raising `limit` is not enough. Take the `next_page` cursor from the response and send it as the `page` query parameter to fetch the rest. This endpoint requires an `org:admin` OAuth access token and does not take Admin API keys.